Lukka Prediction Markets Data MCP, a connector in the Claude marketplace, returns structured data when a user asks for markets on a topic, a specific event or a price history. The results cover events with their outcomes, current and latest pricing with bid/ask, open interest, and traded volume and trade counts over 1-hour and 24-hour windows. OHLC (open, high, low, close) price history is available per outcome.